# Decision guide: making a Claude Tag gateway available in more Slack channels

A gateway is a service you run that lets Claude Tag call your internal systems with a short-lived identity token. Its reach comes from access bundles. Adding a gateway to a bundle creates a connection there, with the gateway's host as the allowed website, and Claude uses the gateway only in channels where such a bundle applies, within the limits for channels with guests and Slack Connect channels.

**The gateway is registered but in no bundle.** This happens after clicking **Not now** at the end of registration. On the **Federated agent access** page, click **Add to bundle** in the gateway's row of the **Gateways** table. The dialog opens at the bundle step, where you choose from the **Access bundle** list or create a bundle (**New bundle** if shown, **Bundle name**, **Create bundle**) and then click **Add to bundle**.

**You created the bundle in the connect dialog and no channel has the gateway.** Such a bundle applies nowhere until an admin chooses places for it.

**The gateway is in a bundle and more channels need it.** Apply that bundle to the additional places. No second bundle is required.

**A different bundle should carry the gateway too.** One gateway can belong to several bundles and applies wherever any of them does. The row action now reads **Add to another bundle**. The list offers only bundles that don't contain the gateway yet, and a note saying it is already in a bundle is not an error.

**Which route to the bundle step?** Use the row action. Typing the address into **Connect a gateway** again also gets there, but it first reruns the connection check unless you skip it. That rerun counts toward the check limit and leaves the stored result unchanged.